Someone preparing an AI/ML presentation, a software launch or digital transformation content will find those uses listed for one theme in Anthropic's theme-factory skill, along with tech startups and innovation showcases. The theme with this list of five best uses is Tech Innovation, a bold, modern, high-contrast design defined in the anthropics/skills repository on GitHub.